**Q: My Claude Code command does its job, but the output looks kind of amateur next to other plugins I've installed. What small things should I tidy up before sharing it?**

The plugin-dev plugin's command-development skill lists seven such details under professional polish in its marketplace-considerations reference. Four concern how the output looks: use emoji and symbols consistently, align output columns neatly, format numbers with thousands separators, and apply color and formatting appropriately. The other three tell the user what is happening: provide progress indicators, show the estimated time remaining, and confirm operations that succeed. For a command that processes many files, that would mean aligned result columns, a visible sign of progress with a time estimate, and a clear confirmation at the end.